Where a sign-in starts decides whether you should ask for a refresh token. A person signing in with Claude (a Beta Service) from your own product is the right occasion. A person connecting your connector from Claude is the wrong one, because asking again in that new sign-in can end the refresh token that your product has for them. The `scope` value in question is `offline_access`: omit it in the connector flow and request it in the product flow.